**Variables that defeat Claude Code's 200K limit on unrecognized models**

`CLAUDE_CODE_DISABLE_UNKNOWN_MODEL_WINDOW_ENFORCEMENT=1` and `CLAUDE_CODE_MAX_CONTEXT_TOKENS` can each undo the 200K cap that `CLAUDE_CODE_DISABLE_1M_CONTEXT=1` normally sets. This happens when the model ID is one Claude Code doesn't recognize, such as an LLM gateway alias, and the user has either set the first variable or used the second to raise the assumed window past 200K. Claude Code then warns that the 200K limit isn't enforced. Running `claude update` can resolve it: a version that recognizes the ID as a 1M-context model enforces the limit with no further configuration.